**We never set `show_full_output` in our Claude Code Base Action steps. Since it's off by default, the full output never gets shown, correct?**

Not quite. In the Claude Code Base Action (`anthropics/claude-code-base-action`), `show_full_output` does default to `'false'`, but there is an exception: the action enables it automatically whenever GitHub Actions debug mode is active. A run in debug mode therefore shows the full JSON output even though your workflow file never sets the input.

The exception matters because of the warning attached to this input. Showing the full JSON output may expose secrets, and the action's README points to its security documentation for the considerations involved. That warning applies whether you set `show_full_output` yourself or debug mode turns it on.